# Design note: what the MCP Inspector CLI and web client share

The MCP Inspector offers a scriptable CLI and a web client. Two areas behave the same in both: editing the catalog of named servers, and reaching remote servers through a proxy.

## One write path for the catalog

The CLI methods `servers/add`, `servers/edit` and `servers/remove` use the same code as the web client's server list. A secret therefore has one destination whichever interface receives it. An `env` value passed on the command line with `-e`, or a client secret, is placed in the secret store just as the UI would place it. One exception matters for scripts: when that store is in memory, the CLI refuses a write with `-e` values and refuses a `--rename`, since the secrets would not outlive the run.

A web client that is open at the time picks up a catalog change made from the CLI. For example, a developer with the web client running can add an entry from a terminal, and the web client takes in the new entry. These writes apply to the writable catalog only, and `--config` is refused.

## One convention for proxies

The web client's backend follows the same proxy rules as the CLI when connecting to remote HTTP/SSE servers. `HTTPS_PROXY` and `HTTP_PROXY`, along with their lowercase forms, choose the proxy, while `NO_PROXY` names hosts that skip it. Since these conventional variables carry the setting, there is no need for an Inspector-specific flag. The proxy agent is loaded lazily, which leaves runs without a proxy free of any cost for the feature.